**Q: Does the frontend of the email agent demo have to poll for state changes? I was about to add a timer that refetches.**

You don't need the timer, because the server pushes changes over WebSocket. In the email agent demo from anthropics/claude-agent-sdk-demos, two server-to-client messages carry this traffic:

```typescript
// State updated
{
  type: 'ui_state_update',
  stateId: string,
  data: any
}

// Component instance to render
{
  type: 'component_instance',
  instance: ComponentInstance,
  sessionId: string
}
```

A `ui_state_update` message is sent when UI state (the persistent data behind a custom component) is updated. It identifies the state with `stateId` and includes a `data` field. A `component_instance` message delivers a component instance for the client to render, in `instance`, along with a `sessionId` string.